Two folders, two shell sessions and a sticky note about which is which: that is how a weather-alert service manages resources in its own Claude API organization and in a separate research organization. The maintainer wants one configuration.

Anthropic's Terraform provider supports several identities in one configuration, with each extra identity in its own aliased block:

```hcl
provider "anthropic" {
  organization_id = var.organization_id
}

provider "anthropic" {
  alias           = "research"
  organization_id = var.research_organization_id
  profile         = "research"
}
```

The first block takes whatever the environment provides, such as a federation profile named in `ANTHROPIC_PROFILE` or the active `ant auth login` profile. The second uses only the research profile. After `ant auth login --profile research`, the first block also picks up that profile unless an environment variable comes earlier in the lookup order, and the provider stops with an error. `ant profile activate default` switches back.